**Q: Saw `claude_meetings_auto_join_default_enabled` in the Claude compliance feed. Does that mean one member switched on their own Auto-join?**

It reports an organization setting rather than one member's choice. The update records a change to whether Auto-join in Claude Meetings is preselected and offered to members who have not chosen.

The Claude Compliance API returns it through `GET /v1/compliance/activities`, as one object in the `updates` array of a `ClaudeOrganizationSettingsUpdated` activity. `previous_value` holds the organization's setting before the change and `current_value` holds it afterward. Each field is optional and is a boolean or null.

```json
{
  "type": "claude_meetings_auto_join_default_enabled",
  "previous_value": true,
  "current_value": false
}
```